Ruth, a platform operator, needs a catalog of her company's Model Context Protocol (MCP) servers. Her shortcut is to clone the code behind the official MCP Registry, deploy it on her own machines, and ask its maintainers for help if something breaks.

That plan has a gap. The official MCP Registry codebase is not designed for self-hosting, and the registry maintainers cannot provide support for that use case. Forking remains her choice, but her team would then have to maintain and operate the fork independently. Ruth should count that ongoing work before committing. A private registry can also implement the OpenAPI spec that the MCP Registry (currently in preview) defines, which gives MCP host applications a standardized interface and lets the registry benefit from existing host application support.